**Q: I'm a new analyst and my team uses the buyer-list skill from Anthropic's Investment Banking plugin. What should I know about the company we're selling before any buyer names come up?**

A: Step 1 of the buyer-list skill in anthropics/financial-services is understanding the target, the company being sold. It covers five areas. The first is the company's description, sector and business model. Next come revenue, EBITDA and growth profile. The third is key assets and capabilities: IP, customer relationships, geographic footprint and team. The fourth is the expected valuation range. Last are the seller's preferences, which include a strategic versus a financial buyer, management continuity and timeline.